**Q: A few of our engineers have great Claude Code setups, but nobody else knows about them and new hires start from zero. How do organizations share this stuff?**

Plugins address this problem, which Anthropic's May 2026 large-codebase article describes as good setups staying "tribal." A Claude Code plugin bundles skills (on-demand expertise), hooks (event-triggered scripts) and MCP configurations (connections to external tools and data) into a single installable package. According to Anthropic, a new engineer who installs the plugin on day one immediately has the same context and capabilities as colleagues who were already using Claude. When the plugin changes, updates can be distributed across the organization through managed marketplaces.